**Decision Guide: Does Ample Computer Fit the Project?**

Ample Computer, found in the Claude marketplace at claude.com/marketplace/plugins/ample-computer, is hosting that Claude operates for the user. Four questions match a project against what its listing says it can do.

**1. What kind of thing is being hosted?** The plugin deploys websites, web apps and APIs and publishes them online with a live URL. It can also add databases, file storage and servers.

**2. Which language is it written in?**
- If the project is a static website, or an app in Node.js, Python, Go, Ruby, PHP, Java, .NET, Elixir or Rust, Ample Computer sets it up on its own.
- If it uses any other language, Claude can create a server, install whatever the app needs and run the app on that server.

**3. Does work need to happen on a timer, or continuously?**
- For a task that repeats at set times, Claude can run a scheduled job. A report every night and a cleanup every hour are the listing's examples.
- For something that stays up, such as a bot or a background worker, Claude can create a server, run commands on it and keep the process running.

**4. Does the app send email?** Claude can send messages from the app's own address, such as hello@yourapp.ample.run. This feature is for paid plans, so a project that depends on it needs a paid Ample Computer plan.

A Go API with an hourly cleanup, for example, gets automatic setup and a scheduled job, and it needs a paid plan if it also sends email from its own address.